**The three built-in servers in Claude Desktop on 3P**

Claude Desktop on third-party (3P) deployments bundles three MCP servers, each selected by its `server` value in a `managedMcpServers` entry:

- `microsoft365` reaches Outlook mail and calendar, OneDrive, SharePoint, and Teams, through Microsoft Graph.
- `websearch` provides web search through Brave, Tavily, Exa, or a search endpoint that the organization hosts.
- `github` reaches repositories, issues, pull requests, and other GitHub data, on github.com or on GitHub Enterprise Server.